# Four mistaken beliefs about Terraform and Claude Tag

Claude Enterprise organizations can manage Claude's Slack settings with Anthropic's Terraform provider, which calls the beta Claude Tag API. The API is available to no other organization type. Each belief below concerns the `anthropic_beta_claude_tag_slack_channel` resource, which declares one channel's settings.

**"The only way out of Terraform is to destroy the resource."** There are two exits. Replacing the resource block with a `removed` block that sets `destroy = false` stops management and leaves the channel in Claude Tag. Destroying the resource is the destructive exit: the channel leaves Claude Tag, and its settings, sessions, memory, and other Claude Tag data are irreversibly deleted.

**"Terraform can only delete what Terraform created."** A channel that was already set up before Terraform managed it loses the same data on a destroy. The removal is just as permanent for that channel as for one Terraform set up.

**"Removing the channel guarantees that Claude goes quiet."** After removal, the channel inherits whether Claude is on. A workspace resource with `enabled = true` turns Claude on in every channel that has no value of its own, so Claude can come back. To turn Claude off, keep the channel resource and change one line in its existing `settings`:

```hcl
enabled = false
```

**"A quick manual fix will stick."** Terraform reverts manual edits. Most changes made outside Terraform survive only until someone next runs `terraform apply`. A lasting change to a managed channel belongs in the resource block, and Claude Tag read-only mode can stop most manual edits before anyone makes them.